# Four wrong assumptions about `initial_events` in Claude Managed Agents

In the Claude Managed Agents beta, a session is an agent instance inside an environment. The optional `initial_events` array on the create call (Python spelling) sends events to a session as it is created. Each assumption below leads to a bug.

**"The events aren't in the response, so they haven't been saved yet."** They have. Every event is validated, persisted in list order and given a server-assigned ID before the create response returns. The response simply doesn't echo them. In Python, `client.beta.sessions.events.list(session.id)` returns the session's event list, where the seeded events can be read.

**"Passing the field at all starts the agent."** An empty list is equivalent to leaving the field out. The agent loop starts at creation only when the list has at least one event. With `[]`, you still send a user event afterwards to begin work.

**"One bad event gets dropped and the others go through."** Validation is all-or-nothing. If any event fails, the entire request is rejected and no session is created, so there is no half-seeded session to look for. The content rules for each event match those of the send events endpoint, the endpoint that posts events to an existing session.

**"A scheduled deployment takes `system.message` here, so a session will too."** The field has the same name in both places, but the accepted types differ. A scheduled deployment's `initial_events` accept `system.message`, and a session's do not. Since validation covers the whole list, a `system.message` carried over from a deployment stops the session from being created.